**Desktop app, Java. The window freezes while Claude answers. Smallest possible fix, and can I abandon the request afterward?**

The default client in the Anthropic Java SDK is synchronous, so the calling thread waits for the response. Insert `async()` into the call and you get a `CompletableFuture` instead:

```java
AnthropicClient client = AnthropicOkHttpClient.fromEnv();

MessageCreateParams params = MessageCreateParams.builder()
    .maxTokens(1024L)
    .addUserMessage("Hello, Claude")
    .model(Model.CLAUDE_OPUS_5_6)
    .build();

CompletableFuture<Message> message = client.async().messages().create(params);
```

To abandon the request, cancel that future. On Java 9 or later, canceling also aborts the HTTP request and stops any retries. The SDK itself runs on Java 8 and later, so check your runtime version before you rely on that behavior.